# Self-test: true or false on Anthropic Go SDK tracing

Decide on each statement about OpenTelemetry tracing in the Anthropic Go SDK before reading its answer.

**1. The only way to supply a tracer provider is `otel.SetTracerProvider`.**

False. A tracer provider, the object that creates spans, can also be passed straight to a client: `anthropic.NewClient(option.WithTracerProvider(provider))`.

**2. The traces content mode is chosen with a client option.**

True. `option.WithOpenTelemetryTracesContentMode(...)` goes into the `anthropic.NewClient` call, where it can sit beside the provider option:

```go
client := anthropic.NewClient(
    option.WithTracerProvider(provider),
    option.WithOpenTelemetryTracesContentMode(option.OpenTelemetryContentModeContent),
)
```

**3. A provider may be registered after the call you want traced.**

False. It has to be registered before the first SDK call that should be traced.

**4. In a connected trace, the Claude API span is the outermost span.**

False. It is the innermost of three. When the SDK is called from within an application span, the application span holds the SDK span and the SDK span holds the API span.

**5. Having a tracer provider is enough for Claude API spans to join a Go application's trace.**

False. Joining requires the `traceparent` request header, and the SDK omits that header when no propagator is registered. Since OpenTelemetry for Go ships with no default propagator, the application must call:

```go
otel.SetTextMapPropagator(propagation.TraceContext{})
```